A Messages API request or Managed Agents session has its spans delivered to each enabled OpenTelemetry destination covering the workspace it runs in, so two such destinations both receive them. You set coverage when adding a destination in the Claude Console. To include the Default Workspace and any future workspaces along with the existing ones, choose **All**. For the same coverage minus certain workspaces, choose **All except**. To limit a destination to just the workspaces you name, choose **Selected**.